Getting from an open problem to a sponsored Specification Enhancement Proposal (SEP) in the Model Context Protocol (MCP) project usually involves two groups. Framing the problem falls to an interest group. Solving it, and sponsoring any SEP that comes out of the work, falls to a working group. The solving group can be an existing working group, or the interest group can start a new one by following MCP's forming-a-group process.